# Review of a draft rollout memo for Claude for Government

An agency's project lead circulated a rollout memo. The reviewer's comments follow each excerpt.

> "Our deployment has two layers: the agency and its staff."

**Comment:** There are three levels. Claude for Government is organized as a tenant, then organizations, then users. The memo omits organizations, the groups of users who share seats and policies.

> "We are required to create an organization for every office."

**Comment:** This is a choice, not a requirement. The agency can operate as a single organization or create one per bureau, office, or program. Add organizations if we need separate billing accounts so that one group's usage never draws down another's balance, separate usage reporting by bureau or program, or different product settings, seat tiers, or access rules for parts of the agency.

> "We will create the billing account ourselves on launch day."

**Comment:** Anthropic sets up one or more billing accounts with the agency. Please also define the term for readers: a billing account is where our credits and seats live.

> "Staff can get started with the Claude mobile app."

**Comment:** Remove this line. Claude for Government isn't available in the Claude mobile apps. Members work in the Claude apps that the agency makes available, Claude Desktop being one example.

> "Everyone sees the same first screen in the portal."

**Comment:** The landing view varies. Members without an administrative role arrive at their account view, and organization owners arrive at the organization admin view. Tenant administrators get to the tenant view through the **Switch to tenant view** link in the footer of the organization admin view.